For an agent to remember things from one session to the next in the Claude Managed Agents beta, it needs storage that outlives a single session. You supply that by adding a session resource of the kind `memory_store`. The underlying feature, memory stores, includes versions, redaction and preconditions. If your tools run on a self-hosted sandbox (your own infrastructure or VPC), a local copy is kept in sync by the SDK worker.